**Q: I've connected a pile of MCP servers to Claude Code over the months. The ones I never call are free, right?**

They aren't free. Every MCP server connected to Claude Code adds its tool names and its instructions to the context, so a server you don't need still takes up room. MCP servers are how Claude Code reaches external systems that have no CLI, and they are worth keeping for the systems you use.

For the rest, run `/mcp` in a session to open the panel and turn off the servers you don't need. If one of those systems also has a CLI, that tool is usually the easiest way for Claude to get in.